Who chooses how much Claude Sonnet 5 thinks before it answers? The model makes that choice itself, and it does so by default. A developer can still steer the depth through the `effort` parameter. Earlier Claude models offered a manual arrangement built on `budget_tokens`, known as extended thinking. The arrangement on Claude Sonnet 5, where the model decides and `effort` guides it, is called adaptive thinking.